Put `claude-haiku-4-5` next to `claude-sonnet-4-6` and the two strings look like the same kind of name. They work differently. On the Claude API, the first is an alias that points to the most recent dated snapshot of Claude Haiku 4.5. The second never redirects to a newer or better-performing version, since it refers to a single fixed snapshot of Claude Sonnet 4.6. For the 4.6 generation and later, that dateless ID is the release's canonical model ID.